Rosa runs a community garden and wants a web app where members can sign up for plots and watering shifts. She has a clear picture of what it should do, but she would rather explain it in sentences than write both the part that runs on a phone and the part that runs on a server.

Exotool is a plugin aimed at that way of working. It is listed in the Claude plugin marketplace at claude.com/marketplace/plugins/exotool. According to its listing, Exotool lets users build secure, full-stack Progressive Web Apps (PWAs) by describing them. Rosa would describe her app, and Claude would design the screens, the logic and the stored data in her Exotool account. Exotool then compiles that design into the device-side code and the server-side code, which together cover both halves of the app she was reluctant to write by hand.